The `mcp-tunnel` chart, published at `oci://us-docker.pkg.dev/anthropic-public-registry/charts/mcp-tunnel`, is Anthropic's Helm chart for MCP tunnels, which are in research preview on Claude Platform. Installing it puts the tunnel stack on a Kubernetes cluster and attaches it to a tunnel. This command installs version 2.1.0 into the `mcp-tunnel` namespace using the edited `values.yaml`, and it serves both the programmatic-access and the manual setup:

```bash
helm install mcp-tunnel \
  oci://us-docker.pkg.dev/anthropic-public-registry/charts/mcp-tunnel \
  --version 2.1.0 \
  --namespace mcp-tunnel --create-namespace \
  -f values.yaml
```